# Decision guide: choosing an identity and a client for WIF administration

Calls to the Claude Admin API endpoints for Workload Identity Federation (WIF) need an `org:admin` bearer token. Two choices determine the setup.

## Which identity should make the call?

Signing in yourself produces a token that acts as a user. Federation, in which a workload exchanges its identity token under a federation rule, produces a token that acts as a service account. The permissions differ: a federated token cannot carry out every WIF management operation. Interactive login fits work at your terminal, and federation fits CI and automation.

## Which client should a federated workload use?

**The Claude SDK.** Build the client with no arguments, for example `anthropic.Anthropic()` in Python, and identify the rule through the environment:

- `ANTHROPIC_FEDERATION_RULE_ID`, the `fdrl_...` ID of the `org:admin` rule
- `ANTHROPIC_ORGANIZATION_ID`
- `ANTHROPIC_SERVICE_ACCOUNT_ID`, the `svac_...` ID of the rule's target
- `ANTHROPIC_IDENTITY_TOKEN_FILE`, or `ANTHROPIC_IDENTITY_TOKEN`

Explicit constructor arguments work as an alternative. Make sure that `ANTHROPIC_API_KEY` and `ANTHROPIC_AUTH_TOKEN` are unset, since each wins over federation.

**The `ant` CLI.** It reads the federation variables as well, or accepts `--federation-rule`, `--organization-id`, `--service-account-id` and `--identity-token-file`. A job with more than one `ant` command should use a federation profile instead.

With either the SDK or the CLI, you write no exchange code. The client swaps the identity token on the first request, and ahead of the access token's expiry it rereads the identity token and swaps again.

**curl.** The workload handles the exchange. It trades the JWT for a short-lived `org:admin` bearer token, using the same token exchange as any other federated workload, and places the token in the `authorization: Bearer` header.